Priya coordinates volunteers for a community food bank. Messages reach her by email, by text and by iMessage, and she wants to know which of these an AI assistant could take on and whether it could also look back at past phone calls.

The Inkbox plugin in the Claude marketplace covers each of these through a communication identity that belongs to the assistant. Its listing says the assistant reads and sends from its own inbox, keeps its threads organized, handles its own text and iMessage conversations, and reviews call history and transcripts. The inbox and conversations are the assistant's own, so volunteers would write to the assistant's address or number. Calls are read-only in Inkbox: the assistant can review calls that already took place, but it cannot place, answer or end them.